**Scheme, host, and port only: the console address on a self-hosted server**

An address like `https://console.example.com:8443` has the right shape for a self-hosted Claude Managed Agents server. Append `/console` and the server log reports `console.url carries a path`. Swap `https` for `http` and it reports `console.url is not an https URL`. Each fix is followed by a server restart. The address belongs in the `console.url` setting, which risk detection emails need in order to link to the console.